A landscaper uses the free version of HubSpot and hopes his campaign posts will be queued up there once the designs and captions are done. According to the canva-creator skill in Anthropic's small-business plugin, staging social posts in HubSpot requires Marketing Hub Professional. The skill confirms the HubSpot tier in its pre-flight check, so the limit comes up before the posting calendar is built.

On HubSpot Starter or Free, the skill skips Stage 5, which is HubSpot staging, and exports a CSV instead. The details are kept in the skill's `reference/hubspot-staging.md` file. For the landscaper on Free, the campaign ends with a CSV export in place of staged posts. An owner with Marketing Hub Professional would continue to the staging stage.